Step 3 of the bid/no-bid process in the Claude for Manufacturing `customer-inquiry-intake` skill treats a customer's answer as new source material. The answer re-enters extraction carrying its own source reference, and the recommendation is re-scored on the fuller picture. It revises the existing inquiry and never opens a new one. Where an answer flips the recommendation, the skill tells Claude to say so plainly and to explain why, because a silent reversal destroys the estimator's ability to trust either version.